Lucia is laying out a toolbar for a company's in-house meeting client, with buttons for microphone, camera, sharing, messages, recording, the attendee list, admitting guests and side rooms. She needs the entry point behind each button. In the Zoom Windows Meeting SDK, these core features all start from `IMeetingService`, which has one controller per feature domain.

Audio comes from `GetMeetingAudioController()` and video from `GetMeetingVideoController()`. Screen sharing uses `GetMeetingShareController()`, chat uses `GetMeetingChatController()`, and recording uses `GetMeetingRecordingController()`. The attendee list is under `GetMeetingParticipantsController()`, and admitting guests is under `GetMeetingWaitingRoomController()`.

Breakout rooms take one more step. The code calls `GetMeetingBOController()` and then one of its `GetBO*Helper()` methods, such as `GetBOCreatorHelper()`. The Zoom plugin's guide warns that controllers return `nullptr` outside a meeting, so Lucia's code should fetch them after joining.